**The "Enable for your organization" toggle for Cowork**

**Enable for your organization** is the toggle that turns Cowork on for an organization. It sits under **Organization settings > Cowork**, at `https://claude.ai/admin-settings/cowork`. Applying the HIPAA configuration, an organization setting for organizations that handle protected health information under a Business Associate Agreement with Anthropic, can turn Cowork off. This holds for both the unified configuration on Claude Enterprise plans and the earlier (local mode) one. An Owner should therefore open that page after the configuration is applied and make sure the toggle is on.